# Questions about what a mod's drawing test proves

**Does a Claude Code mod test run the real drawing code?**
It runs the mod's part. `$.ui.mount` draws a render site, a place where a mod can draw, by way of the mod's `ui.render` hook. The handle it returns can press, type into, and find the elements that came out. All of this happens under `claude plugin test` without a session.

**Which app is being tested?**
The one named in the `surface` field of the object passed to `$.ui.mount`, for example `'terminal'` or `'desktop'`. Looping over `['terminal', 'desktop'] as const` and mounting once per value covers both in a single test.

**How does a test notice a tree the app can't accept?**
Call `find` on the handle for an element that the mod's hook contributes, and assert that it exists. That is the check for an element tree that isn't valid for the chosen `surface`:

```typescript
expect(await ui.find({ key: 'more' })).toBeDefined()
```

Here `ui` is the handle and `more` is a key the mod gave to one of its buttons.

**Does a pass mean the layout looks right?**
No. How the app paints a tree is outside what the test checks. View any new layout in a real session in addition to testing it.

**Can a test tell whether the hook dropped the content beneath it?**
Yes, on Claude Code v2.1.321 or later, through the handle's `keepsBeneath()` method. A hook passes an event on with `next(e)`. The method resolves to `true` when the value returned by that call is part of the drawing, and to `false` when the hook left it out. This applies to tests that have no `ui.render` stub, meaning no test function answering that event in Claude Code's place. If the test registers such a stub, search with `find` for what the stub drew.